**Briefing for administrators: rolling out Claude Enterprise inference hooks**

**Status.** Inference hooks check prompts before those prompts reach Claude. According to Anthropic's announcement in the Claude changelog, they are now out of beta. The changelog entry lists the department as Security and the account type as Enterprise, and the feature is for Claude Enterprise organizations.

**Who configures them.** Configuration belongs to two roles in the organization, Owners and Primary Owners.

**Where the settings are.** The admin page is named Inference hooks and appears under Data and privacy. It includes a switch labeled "Enforce verdicts". A verdict is the allow or deny answer that a prompt receives when it is checked.

**What has to be installed on devices.** Nothing does. Anthropic's servers run the hook, which is why it takes effect across supported Claude products without software being added to any person's device. The coverage is stated for supported products, and administrators should keep that condition in mind when they describe the feature to colleagues.

**How quickly enforcement must be turned on.** The organization sets the pace. Anthropic provides three controls for this purpose:

- Shadow mode
- A rollout percentage
- Role exclusions

These controls let an organization turn enforcement on at the speed that it chooses.